**Q: Our nonprofit's leadership struggles to keep up with outside news. Has a food bank automated that kind of monitoring with Claude, and what does it watch?**

Mid-Ohio Food Collective has. According to Anthropic's case study, one of its developers built a recurring research environment on the Claude API that scans news and publications for anything that could affect food banking. It follows crop losses and overproduction of particular crops, and economic conditions for the people the food bank serves, such as fuel and utility prices. It also tracks regulatory changes in Ohio or in other states that could spill over into its work, along with environmental and technology changes. Mark Mollenkopf, Director of Software Engineering, said the purpose is to keep the team and its leadership current on conditions affecting neighbors.